**Letting the Python SDK run Claude's tool calls**

"When is the next ferry to the island?" A harbor information app has a Python function that knows the answer, and its developer would rather not write the plumbing that runs the function and passes the answer back to Claude.

The tool runner in the Anthropic Python SDK, `client.beta.messages.tool_runner()` in the `beta` namespace, handles tool calls automatically. You hand it functions decorated with `@beta_tool` and loop over it:

```python
from anthropic import Anthropic, beta_tool

client = Anthropic()


@beta_tool
def next_ferry(destination: str) -> str:
    """Get the next ferry departure time.

    Args:
        destination: The port to sail to
    """
    return "14:20"


runner = client.beta.messages.tool_runner(
    max_tokens=1024,
    model="claude-opus-5-6",
    tools=[next_ferry],
    messages=[{"role": "user", "content": "When is the next ferry to the island?"}],
)
for message in runner:
    print(message)
```

Each pass through the loop is one API request. When a response calls one of the supplied tools, the runner executes that tool, and the result reaches the model on the following iteration.